**What still works through the Admin API when an identity provider manages users**

Even in a Claude Enterprise (claude.ai) organization whose identity provider handles provisioning, roles, or membership, an administrator can still look things up and still end a member's sessions through the Admin API. The single sign-on mode makes no difference to either task. Lookups such as listing members are reads, which work regardless. Ending sessions is the beta operation called signing a member out everywhere, at `POST /v1/organizations/users/{user_id}/sign_out`.